**Incident walkthrough: a long browsing session stops at image 21**

Consider an agent built on the Claude API's browser use tool, the `browser_toolset_20260801` client toolset. Its executor returns full-size screenshots, and short sessions succeed. In a longer session, a request fails with `invalid_request_error` and Claude produces nothing.

**Why there was no output.** The API checks the toolset entry and all member `tool_use` and `tool_result` blocks in the conversation before Claude runs. Earlier results are part of that check, not only the newest one.

**Cause.** Two size rules govern an `image` in a member result. One is the model's image size limits. The other is a stricter per-image limit that takes effect once a request holds more than 20 images, a count that includes screenshots and `zoom` images from earlier results. The agent's screenshots met the first rule and broke the second. The API doesn't downscale toolset images, so nothing shrank them.

**A first fix that fails.** Deleting old `tool_result` blocks while keeping their `tool_use` blocks lowers the image count but breaks another rule. Any member call from an earlier turn without a matching result is rejected, even a call that the executor never ran because a previous action failed.

**A second fix that fails.** Moving the screenshot into some other kind of content block is also invalid. A member result may contain `text`, `image` and `browser_state` blocks only.

**The fix that works.** The executor resizes each screenshot before returning it. For sessions that can pass 20 images, it targets the stricter limit.

**Ruled out along the way.** A `model` that doesn't support `browser_toolset_20260801` triggers the same error type, but the earlier successful requests with that model excluded this cause.